A vice president receives review notes saying that a figure is inconsistent somewhere in the presentation, and she loses time hunting for the slide. The ib-check-deck skill in the Pitch Agent plugin of Anthropic's anthropics/financial-services repository avoids such notes by requiring slide-level attribution for every finding. It tells Claude to pull text from every slide and keep track of which slide each line came from, so that a finding can read like the skill's own example: "$500M appears on slides 3 and 8, but slide 15 shows $485M". Claude then writes the extracted text to a file that the number-checking script can process. The skill's reasoning is that a deck with 30 slides is too much to hold reliably in working memory.